**Q: New to this. How does my Zoom Video SDK web app know when another person turns their camera on or off, and how do I show their video?**

Listen for `peer-video-state-change`, which the Zoom plugin's Video SDK for Web guide marks as critical. It fires when a remote participant's video state changes, with a payload of `action` and `userId`. When `action` is `'Start'`, attach the video and append the returned element to the DOM. When it is `'Stop'`, detach the video and empty the container.

```javascript
client.on('peer-video-state-change', async (payload) => {
  const { action, userId } = payload;
  if (action === 'Start') {
    const element = await stream.attachVideo(userId, VideoQuality.Video_360P);
    document.getElementById(`video-${userId}`)?.appendChild(element);
  } else if (action === 'Stop') {
    await stream.detachVideo(userId);
    const container = document.getElementById(`video-${userId}`);
    if (container) container.innerHTML = '';
  }
});
```